**Tracking how an agent has changed over time**

Agents in the Claude Managed Agents beta gain a new version each time their configuration changes, and the complete history can be fetched for review. The API delivers that history in pages, but Python code doesn't need to request them one by one, since the SDK can retrieve them all. The operation is List versions. Given an SDK `client` and an existing `agent`, iterate over `client.beta.agents.versions.list`:

```python
for version in client.beta.agents.versions.list(agent.id):
    print(version.version, version.updated_at.isoformat())
```